**Q: I manage Claude for my company. One department is on the Team plan and we're weighing Enterprise for the rest. Would Claude Cowork work for us on either one?**

Yes, on both. Claude Cowork, where people collaborate with Claude on shared workspaces and long-running tasks, can be used on the Team plan and on the Enterprise plan. The department already on Team has a plan that supports Cowork, and choosing Enterprise for everyone else would also give them a plan that supports it. Browser use in Cowork can likewise be set up for Team and Enterprise plans.